IT and engineering organizations looking for modernization work with a high return on investment (ROI) are the audience for one of Anthropic's guides on claude.com. The guide says it supplies actionable strategies for spotting such opportunities, specifically ones that line up with a company's strategic business objectives. Its title is The Code Modernization Playbook.